New developers need context before they can understand a system and maintain it effectively, and documentation supplies that context. Anthropic says that running one command or writing one text prompt is enough to have an agentic coding tool produce it. The tool it names is Claude Code, alongside other agentic coding tools, and it makes the claim in the "Knowledge preservation" part of its Code Modernization Playbook.